The `items` list of the `anthropic_rbac_groups` data source, part of the Anthropic Terraform provider, has a nested schema with six attributes, all of them read-only. Each entry describes one RBAC (role-based access control) Group through `id`, `name`, `role_ids`, `source_type`, `created_at` and `updated_at`. Five of these are strings, while `role_ids` is a List of String.